For six weeks, Tobias has run an experimental extension that organizes the tools on his travel company's Model Context Protocol (MCP) server. It helped in some workflows and got in the way in others. He hesitates to report mixed results, expecting that the authors want agreement so they can settle on a design.

The MCP Progressive Disclosure Working Group, whose repository houses such experimental extensions for organizing MCP primitives (Tools, Resources, Prompts, Tasks), wants reports like his. It deliberately does not try to find consensus early on. It aims to document trade-offs based on feedback from real-world experience, and it solicits deployment experiences and feedback from users of extensions in order to prioritize feature development and changes. Tobias can write up both the gains and the friction in GitHub Discussions on modelcontextprotocol/progressive-disclosure-wg, the venue the group prefers over prolonged Discord threads.